**Credential helpers that need to prompt during Claude Code background auto-update**

A git credential helper that needs to prompt can't answer during background auto-update, Claude Code's unattended refresh of plugin marketplaces and installed plugins. For a private marketplace on an HTTPS remote, this makes the update fail quietly. The existing checkout, meaning the copy of the marketplace already on the user's machine, stays in place, and the user's plugins keep working from the last synced state.